A support engineer named Tomás is asked who set the cleanup period on a shared build machine. Nobody remembers, and he doesn't want to start a whole Claude session to find out.

He can use `resolveSettings()`, an alpha function of the TypeScript Agent SDK that resolves Claude Code settings for a directory without spawning the CLI. The merged value is in `effective`, and the source that supplied it is under the same key in `provenance`:

```typescript
import { resolveSettings } from "@anthropic-ai/claude-agent-sdk";

const { effective, provenance } = await resolveSettings({
  cwd: "/path/to/project",
  settingSources: ["user", "project", "local"],
});

console.log(`Cleanup period: ${effective.cleanupPeriodDays} days`);
console.log(`Set by: ${provenance.cleanupPeriodDays?.source}`);
```

If both lines print `undefined` for the value, nothing has failed. That is the expected output on a machine where no settings file sets `cleanupPeriodDays`. Since the function is alpha, its API may change before stabilization.